**Q: I'm new to Claude Platform on AWS. Where do I configure Enterprise Frontier Safeguards, and what's the rough sequence?**

The configuration happens in the Claude Console, and you reach that console by opening it from the AWS Console. Enterprise Frontier Safeguards (EFS) is in beta, and its setup has three parts:

1. Add your cloud resources, meaning the storage buckets and encryption keys.
2. Turn EFS on for a workspace.
3. Check that the setup is right.

Do your planning before the first part, because some choices can't be reversed. Attaching a customer-managed key to a workspace is permanent, for example, and a workspace's **AWS region** is fixed once you set it.